An event-planning platform has two features on the Claude API. One suggests a quick reply while a planner chats with a caterer, and the other drafts a detailed run-of-show document that nobody reads until the next morning. Both use whichever model the developer tried first, and the chat suggestions arrive too late to be useful.

Model choice is one of the most direct ways to reduce latency, meaning the time the model takes to process a prompt and generate output. Anthropic offers a range of Claude models with different capabilities and performance characteristics, so each use case deserves the model that best fits its needs for speed and output quality.

The chat suggestions are speed-critical, which points to Claude Haiku 5.5 (`claude-haiku-5-5`), the model with the fastest response times. For the overnight document, the developer can weigh output quality more heavily than speed when picking a model.